Status `1` is what `axt-verify` returns for several checkpoint problems in the Access Transparency transparency log (beta). A checkpoint, the log's signed commitment, fails if its origin is wrong, if it lacks a valid signature from any one of the keys built into the release, or if it is a malformed signed note, such as one with a root hash that is not 32 bytes. The log fails if it shrank or cannot prove it extends your saved checkpoint; the output then holds both checkpoints and the proof as standalone evidence. Two signed checkpoints at one tree size with different root hashes also fail.